**Voice settings for Claude on the web and desktop**

Voice settings is where a web or Claude Desktop user changes the voice that Claude speaks with in voice mode. It is found by opening Settings > Capabilities and scrolling down; if Voice isn't there, it is under Settings > General instead. Clicking an option plays a preview, and clicking it again stops the preview. Claude first offers its several voices when voice mode is started for the first time, and each language has its own voices.